One terminal has done everything so far for a developer prototyping a crossword-clue editor. It holds `ANTHROPIC_API_KEY`, the server API key for her self-hosted Claude Managed Agents server, and it just ran `cma-server-admin bootstrap`. Now she wants to try a local worker, the process that runs the agent's tools.

She opens a new shell where `ANTHROPIC_API_KEY` isn't set, which keeps the server API key out of the worker's variables. There she runs the three lines that bootstrap printed, with their real values:

```bash
export ANTHROPIC_BASE_URL='http://127.0.0.1:8400'
export ANTHROPIC_ENVIRONMENT_ID='env_...'
export ANTHROPIC_ENVIRONMENT_KEY='sk-ant-oat01-...'
```

The fresh shell protects variables, not files. The agent's commands can read everything that she can, and on the machine that runs the quickstart stack, that includes the keys in `.env`. A disposable machine is the preferred place for this experiment.